**Review Comments: Compliance API Activity Feed Collector**

The change under review adds a collector that polls the Activity Feed, the Compliance API's log of `Activity` records, and forwards events to a SIEM (security information and event management system). Its description proposes sorting by timestamp, stopping on a short page, and reporting on all Claude Code use.

**Ordering.** The description assumes oldest-first results with unique timestamps. The feed delivers the newest activity first, and several activities can share one `created_at`. Such ties are resolved by activity ID, so any re-sort on our side should use both values.

**Stop condition.** Replace the short-page check with the feed's own signal. Advance through pages with `before_id` until `has_more` comes back `false`. The `first_id` of that closing response is the cursor to use next, and reaching it means the collector is at the present.

**Correlation.** Only the email address is forwarded for matching. Please carry all the join keys: `actor.user_id`, `actor.email_address`, `actor.ip_address`, `actor.user_agent`, and `created_at`.

**Coverage claim.** The planned follow-up, which adds session transcripts, promises "every Claude Code session." That wording overstates coverage. The Compliance API omits Claude Code sessions that authenticate with a Claude Console Developer API key and those that run via Amazon Bedrock, Google Cloud, or Microsoft Foundry. Claude Code cloud sessions, cloud scheduled tasks (formerly routines) among them, are omitted unless they belong to a project in the new projects experience, whose coverage is in beta.

**Device activity.** Drop the phrase "full record of the machine." Local session capture happens as requests reach the Claude API, and on-device activity that is never sent there goes unrecorded.